# Design note: what the Claude for Government plugin upload checks

When an administrator clicks **Add plugins** on the **Plugins** card of the **Config** page and drops a file, Claude for Government applies automatic checks. Some review remains with the administrator.

**File types.** The accepted format is a narrower set than the general plugins reference allows, and a package written only to that reference can fail. Everything in a package must be UTF-8 text, with an optional `icon.png` as the one exception. A file of an unaccepted type is rejected wherever in the package it sits.

**Skills uploaded alone.** A standalone skill has its content examined too. The upload refuses `.py` or `.sh` scripts and other files outside the accepted text formats, frontmatter fields such as `hooks` and `allowed-tools`, and `!` commands in `SKILL.md`. The **Add plugins** dialog names the change that is needed.

**Plugin packages.** Here the upload checks packaging, not skill content. A package that passes has not had its skills reviewed, so the administrator should read each skill before adding it. That advice covers standalone skills as well.

**Code on members' devices.** A text-only package can still carry hooks, which its author sets to run automatically at defined points during a session, for instance a command at session start. They run on the member's machine. The upload preview lists the plugin's name, version and description, plus a **Runs code** marker when the plugin can run code there.

**Timing.** For a skill or single plugin package, the administrator chooses an install behavior and clicks **Add plugin**. Added plugins are saved at once, so the reading belongs before that click.